A developer is building a tabletop role-playing companion in which Claude narrates a campaign. Each chapter ends at a clear moment, and she wants the story so far boiled down at that point, chosen by her own code.

On-demand compaction, a beta feature of the Claude API, fits this goal. Compaction means replacing earlier messages with a summary of them. In the on-demand form, the application picks the moment. When a chapter closes, her app sends one request that includes the `compaction` parameter, set to `{"type": "summarize"}`, along with the `compact-2026-09-04` beta header. Claude answers that request with a summary of the conversation instead of a reply, so no new narration comes back from it. The campaign then continues from the summary.